**Q: Tests for the merchant MCP server in commerce-agents: what's the command, and how do they connect?**

Use pytest on the server's `tests` directory:

```bash
pytest merchant-agent/managed-agents/merchant-mcp-server/tests
```

The suite connects to the merchant-mcp-server over an in-memory MCP session. It exercises the tool table in the server's README in anthropics/commerce-agents. That table covers the read tools such as `get_listing` and `search_listings`, the staged writes such as `stage_price_update` and `stage_promotion`, the writes `discard_change` and `save_memory`, and the live write `apply_change`. This is the server that a hosted merchant agent on Managed Agents calls over streamable HTTP.